**Worked Example: A Support Chatbot Planned Around Claude 3 Tool Use**

Suppose a team in mid-2024 plans a customer support chatbot on a Claude 3 model. Anthropic's May 30, 2024 announcement said that tool use, Claude's means of interacting with external tools and APIs, lets it perform tasks, manipulate data, and provide more dynamic and accurate responses. Several parts of that announcement map onto the team's plan.

*Step 1: answering questions.* Anthropic named support chatbots as its example for answering questions by searching databases or using web APIs, with the aim of instant, accurate responses to customer inquiries. The team gives Claude a tool of that kind.

*Step 2: taking action.* Some requests call for an action and not only an answer. Anthropic's illustration was "cancel subscription", a common action that teams can self-serve with a simple command once Claude converts the natural language request into a structured API call.

*Step 3: reducing the wait.* The team turns to tool use with streaming, which was built into the release. Anthropic said that streaming reduces wait times and enables real-time responses, and it singled out customer support chatbots as a place where conversations become smoother and more natural.

*Step 4: accepting images.* Tools also work with images, according to the release, so Claude can incorporate image inputs in a live application like this one.

Beyond the chatbot, the same announcement offered examples for other work: pulling names, dates, and amounts from invoices, minimizing errors in data entry or file management, and having Claude subagents find the optimal meeting time from attendee availability.